Seventeen desktop actions, covering things like zooming, typing, left-clicking and taking a screenshot, do not need seventeen tool definitions on the Claude API. Anthropic defines them as members of one toolset, with names such as `zoom`, `type`, `left_click` and `screenshot`. Execution stays with the developer, whose application performs each call inside an environment under the developer's own control. This client toolset is the computer use tool, and the `tools` value that enables all of its members is:

```json
[{"type": "computer_toolset_20260801"}]
```